**Finding Claude connectors that show live dashboards or task boards**

A person who wants a dashboard, task board, or design tool to appear live within a Claude conversation needs a connector that can render interfaces. Some connectors (the links between Claude and outside apps) have this capability, and they're called interactive connectors. To find one, browse the Connectors Directory and look for entries labeled with the Interactive badge.